Ten layouts drafted by Claude, one chosen, and then refinement by hand: that is how a two-person health startup produces app screens, according to its Claude customer case study. Fonts, structure and colors are set out in a `design.md` spec that the team wrote and that Claude follows for each new screen it generates. The work began in Claude Design, where the front end of Juno, an AI assistant for people with chronic illness, got its start.